**Briefing: Claude Desktop for Linux (Beta)**

**Status.** Claude Desktop for Linux is in beta. It supports two distributions, Ubuntu and Debian, on the x64 and arm64 architectures. Anthropic says support for additional distributions is coming in the future.

**What is included.** Most features of the Claude desktop app are present on Linux. Claude Code, Claude Cowork, and Chat are all available at launch.

**Plan requirements.** Which of the three products a person can use depends on the plan. Chat is available on every plan, including Free. Claude Code and Claude Cowork are available on the Pro, Max, Ultra, Team, and Enterprise plans.

**What is missing.** Two features are absent. Computer Use is not yet available on Linux, and Anthropic describes it as coming soon. Dictation is also not available in this release.

**What is conditional.** Quick Entry is the desktop app's way of giving instant access to Claude from anywhere in the system, and on Linux its global hotkey depends on the display environment. The hotkey works on X11. On native Wayland it requires the desktop's GlobalShortcuts portal.

**Summary for a prospective user.** Someone running Debian on arm64 with a Pro plan has a supported setup and can use Chat, Claude Code, and Claude Cowork in the beta. That person does not get Computer Use or Dictation in this release, and on native Wayland needs the GlobalShortcuts portal for the Quick Entry hotkey.